**From a list of links to a final answer**

Say your application has just returned a page's accessibility tree containing `link "Getting started" [ref_2]`. A model such as `claude-opus-5-6` may need the linked page, in which case its next turn can ask for a click on `ref_2`, and your code executes that call and reports back. Once the gathered page text, screenshots or tab state cover the task, the turn is a text response to the user. Each round of the browser use tool (`browser_toolset_20260801`) on the Claude API ends in one of these two ways.